**Claude Sonnet 5 and Sonnet 5.5 both list $2 per million input tokens, so their prompt cache hits must cost the same. Am I missing something?**

Yes, the cache hit multiplier differs. Claude Sonnet 5.6 and Sonnet 5.5 charge 0.05x the base input price when a request reads from the prompt cache, which is $0.10 per million tokens. Claude Sonnet 5 uses 0.1x, or $0.20 per million tokens.

The 0.05x multiplier also applies to Claude Opus 5.6 and Opus 5.5, where a hit costs $0.20 per million tokens. The Fable and Mythos 5.2 and 5.1 models go lower, at 0.025x. Every Claude model outside those groups uses 0.1x.